**Q: Claude called my MCP App's tool twice and now there are two copies of the widget in the chat. Doesn't the host clean up the old one?**

No. An MCP App is an interactive widget that a connector's tool renders inside a Claude conversation, and each time Claude calls such a tool it mounts a separate iframe for the result. There is no host API that unmounts the earlier instances when a newer one appears. Two calls leave two live copies, three calls leave three, and by default all of them stay in the conversation. If only the latest copy should work, your widget code has to handle that itself, for example by having older instances detect a newer sibling over `BroadcastChannel` and disable themselves.